**Beginner here. I copied my `thinking` settings, including the mismatch option, into a Claude API token counting call. Anything else I have to send?**

One more thing: the beta header. `prefix_mismatch_behavior` controls what happens to a thinking block whose preceding content changed after Claude produced it. Token counting on the Claude API accepts that setting under the same header that Messages requests use for it:

```text
anthropic-beta: thinking-binding-controls-2026-08-01
```

The setting itself sits in `thinking.block_binding`:

```json
{
  "thinking": {
    "type": "adaptive",
    "block_binding": {
      "prefix_mismatch_behavior": "drop_block"
    }
  }
}
```

The API doesn't store the setting between requests, so an earlier Messages call that sent it does nothing for your count; include the header and the setting each time. If the error still asks for the header, the header didn't arrive.